A restriction or a ban on the Claude API can reach an entire organization because of what a single end customer did, if the organization has no user profiles. End customers are the customers who use Claude through the organization's product or platform, and their requests arrive under the organization. A user profile, created per end customer, lets Anthropic tell that customer's traffic apart so that enforcement can apply to the one profile instead.